**How a direct tool call is marked**

With regular tool calling on the Claude API, the model requests a tool itself, whereas Programmatic Tool Calling (PTC) has Claude write code that calls tools in the Code Execution environment. The Claude Cookbook's Python tutorial on PTC (November 24, 2025) makes the origin of a call visible through a caller line in its response visualizer. All tool calls in its regular run came straight from `claude-sonnet-4-6`, such as the `get_custom_budget` request for ENG005, so each one reads "Caller: model (direct)".